A data engineer is designing a warehouse table for records of Claude sessions. So far she has guessed the columns from one sample response, and she worries that the sample did not show everything.

The Claude Compliance API's local session object, returned by `GET /v1/compliance/apps/sessions/local/{local_session_id}` and by the list endpoint, has a defined set of fields. Its `type` is `"compliance_local_session"`, and the rest are:

- `id`, the session identifier.
- `created_at` and `updated_at`, the times of the first and last retained inference calls.
- `organization_uuid` and `workspace_id`, which say where the session belongs.
- `product_surface`, the product it ran in.
- `tags`, a map of key text to value text.
- `truncated`, a boolean that defaults to false.
- `user`, the authenticated user at the time.

Her columns for `product_surface` and `workspace_id` must allow null, because both fields can be null.